A developer building a help chat for a bicycle shop has pasted every product description into one enormous prompt. Whenever the e-bike warranty changes, she scrolls through hundreds of lines to find the right paragraph, and bad answers are hard to trace.

Anthropic's guide to customer support agents on Claude uses a layout that fits this problem. In its Acme Insurance example, each product's information is a separate Python string constant in `config.py`. Regular policies live in `STATIC_CAR_INSURANCE` and EV policies in `STATIC_ELECTRIC_CAR_INSURANCE`. The pieces are joined into one prompt later.

The reason is debugging: when a complex prompt is written one subsection at a time, individual parts can be adjusted quickly. Her shop could follow the same pattern:

```python
STATIC_ROAD_BIKES = """
<static_context>
Road bikes: ...
</static_context>
"""

STATIC_EBIKES = """
<static_context>
E-bikes: ...
</static_context>
"""
```

A warranty change now touches only `STATIC_EBIKES`.